**Where the file in `kubectl apply -f` comes from for a tunnel change**

What `kubectl apply` or Kustomize deploys for a Claude Enterprise MCP tunnel is rendered chart output. To produce and apply it, change to the folder containing `values.yaml` and fill in the verified version and digest:

```bash
helm template mcp-tunnel oci://us-docker.pkg.dev/anthropic-public-registry/charts/tunnel:<chart-version>@<chart-digest> -n mcp-tunnel -f values.yaml > rendered.yaml
kubectl apply -f rendered.yaml
```

Kustomize can stand in for the second line. The rendering is done by `helm template`, which writes `rendered.yaml`.